A two-person advisory practice is weighing Anthropic's Claude for Financial Advisors plugin, a set of ready-to-run workflows for Claude Cowork that pull live data from a firm's existing tools through third-party connectors. The office manager has one worry before going further: the firm's mail runs on Microsoft 365, and she has noticed that Gmail comes first on the plugin's list of email systems. Would they have to switch?

They would not. The plugin ships a connector for each of two email systems, Gmail and Microsoft 365, and either one can be the firm's email. Its email list, the file `partials/connectors/email-examples.md`, says so directly: "The list gives examples, not a preference." Gmail's place at the top carries no ranking, so the practice can keep Microsoft 365 and use the connector that the plugin provides for it.